**Runbook: create a workspace and attach it to a telemetry destination**

This procedure applies to Claude Platform on AWS, where AWS IAM actions prefixed `aws-external-anthropic` authorize each route. A telemetry destination is an export target that can receive telemetry from every workspace in the organization, in every region. Every action below is a CloudTrail Management event, the class for control-plane operations.

**Set up the workspace** under `/v1/organizations/workspaces`. Check existing ones with `GET` (`ListWorkspaces`), create the new one with `POST` (`CreateWorkspace`), and confirm it with `GET /{id}` (`GetWorkspace`). Later edits use `POST /{id}` (`UpdateWorkspace`), and retirement uses `POST /{id}/archive` (`ArchiveWorkspace`).

**Prepare the destination** under `/v1/organizations/telemetry_destinations`. Find it with `GET` (`ListAccountTelemetryDestinations`) and read it with `GET /{id}` (`GetAccountTelemetryDestination`). If none exists, `POST` needs `CreateAccountTelemetryDestination`. Run `POST /{id}/test` with `TestAccountTelemetryDestination`. Changes at `POST /{id}` need `UpdateAccountTelemetryDestination`, and `DELETE /{id}` needs `DeleteAccountTelemetryDestination`. Grant the create and update actions only to principals trusted with all of the organization's telemetry.

**Attach the workspace.** When the destination's **Workspaces** option is **Selected**, call `POST /{id}/workspaces/{workspace_id}` with `AddTelemetryDestinationWorkspace`. To undo it, call `DELETE` on the same path with `RemoveTelemetryDestinationWorkspace`. An **All except** list is changed with `UpdateAccountTelemetryDestination` instead.

**Verify** with `GET /{id}/workspaces`, which needs `ListAccountTelemetryDestinationWorkspaces`.

The add and remove actions apply to the workspace in the route. All other telemetry destination actions are account-scoped and take `Resource: "*"`, since a workspace ARN has no effect on them.